Archiving a session on self-hosted Claude Managed Agents can't be undone and can cost the session its `/workspace`, so the copy made beforehand has to be sound. Start by confirming that no error appeared while `tar` made the copy. Next, compare the archive's contents against the files that should be there, and extract it only into a folder with nothing in it. The command that lists those contents for comparison is `tar -tf`.